A farming app collects soil sensor readings, and its developer wants Claude to crunch a season's worth of them by running scripts. Before committing, she needs to know how much machine Claude gets and which Python version the scripts will run on.

The Claude API's code execution tool, declared with type `code_execution_20260120`, lets Claude run code on Anthropic's infrastructure. It uses an isolated container with these resources:

- 1 CPU
- 5 GiB of RAM
- 5 GiB of disk
- Python 3.11, with data science libraries pre-installed

Those numbers set her plan. The readings and any output files have to fit on the 5 GiB disk, and whatever a script loads at once has to fit in 5 GiB of memory. Any helper scripts that she supplies should work on Python 3.11, and she can count on one CPU.